A payments team's tech lead assumes that after a fortnight of trial running, the AI's alert diagnoses will simply go live. Anthropic's On-Call Kit (anthropics/oncall-kit) works differently. Its alert-watch routine, the standing task that follows the alert channels, runs in shadow, which means Claude posts diagnoses to a review channel while humans handle incidents as before. It stays in shadow until the evidence clears the bar. Reaching two weeks triggers a mandatory review, not automatic graduation, so the calendar alone promotes nothing. Paging is handled separately: it gets its own go/no-go decision after that. The tech lead should therefore plan for a review at two weeks and a further explicit decision before anything pages a person.